**Claude Code with a Claude Console API key in a HIPAA-configured Enterprise organization**

A Claude Console API key can be used with Claude Code in a Claude Enterprise organization that has the HIPAA configuration applied, the setting that puts local Claude Code and Cowork under Anthropic's Business Associate Agreement (BAA). Such sessions run without that configuration. Their coverage depends on the Claude Console organization that the key belongs to. If it has zero data retention (ZDR) enabled, the session is covered through ZDR. If it doesn't have ZDR enabled, the session is not covered and must not receive protected health information.